**Q: Two wishes for my copy of the Chat SDK × Claude Managed Agents analyst: it should remember me from one chat to the next, and it should be able to dig around in an open-source codebase. Possible?**

Both are suggested extensions in the quickstart's CLAUDE.md, and both use `resources`. A memory store lets the analyst remember your interests and past briefs across sessions. It is set on `sessions.create`:

```
resources: [{type: "memory_store", ...}]
```

A GitHub repo mount lets it research an open-source repository from the inside:

```
resources: [{type: "github_repository", ...}]
```

The dots stand for further fields. CLAUDE.md says to pull the exact shapes from the `/claude-api` skill's `shared/managed-agents-*.md` docs.